Where an MCP server runs and how it failed both shape the repair when its tools vanish from a self-hosted Claude Managed Agents session. For one hosted within your own network, the question is whether your server has permission to connect to a private address. For one whose connection ended in a `401` error, the new session that you start needs the MCP server's credential, and you supply it by giving that session a vault containing it.